**Q: I asked a side question with `/btw` in a background session and it's still thinking. Do I have to sit and wait, or close the overlay before leaving?**

Neither, provided you run Claude Code v2.1.257 or later. From that version on, `←` detaches you from an attached background session even while the `/btw` overlay is open.

Your side question isn't thrown away. If it's still being answered, it carries on in your absence. When you next attach to that session, the overlay opens again showing the question still in progress or, if it has finished, the answer. Check your version first, because this behavior requires v2.1.257. Agent view, where detaching takes you, is a research preview and may change.